A finance manager trying Claude Cowork for the first time worries that he will have to explain from scratch how a journal entry is laid out and how two ledgers get compared. His month-end close starts in days, and audit prep follows it.

The Finance plugin for Claude Cowork gives him a starting point. It ships with /journal-entry and seven other close-week skills, and it already knows how to match across ledgers and how to structure a journal entry. The plugin streamlines finance and accounting workflows, from journal entries and reconciliation to financial statements and variance analysis, and it speeds up both audit prep and month-end close. He adds the plugin and opens a skill such as /journal-entry in Cowork. Where an admin manages plugins and Finance is not available yet, he can skip the step, since a well-written intercompany reconciliation prompt works without it.